During a rehearsal for a virtual museum tour, a guide drops out of the call and comes back, and the Unity scene now shows her twice, once as a frozen tile. Omar, who maintains this Zoom Video SDK app, needs what appears on screen to match who is actually in the session. The Zoom plugin in Anthropic's knowledge-work-plugins repository covers this in its Unity troubleshooting guide, "Unity Common Issues," under "Rendering/state mismatch."

The guide gives two instructions. Scene state should be kept synchronized from SDK events, so the events are what drive the scene's picture of the session. Participant objects, the app's objects that represent people in the session, should be reset on leave/rejoin transitions. Omar accordingly updates his scene from the events the SDK delivers, and he resets the guide's participant object when she leaves and rejoins instead of carrying the old one forward.